In a React app for remote bookkeeping consultations, the button still reads "Stop Sharing" after the host has cut off a client's screen. The developer wants the button to match reality. The `ScreenShare` component in the partner-built Zoom plugin's screen-share guide for the Zoom Video SDK for Web handles all three transitions with one `isSharing` state.

```typescript
const canvas = document.createElement('canvas');
await stream.startShareScreen(canvas);
setIsSharing(true);
```

Starting creates a canvas and passes it to `startShareScreen`. Stopping calls `stream.stopShareScreen()` and sets the state to false. The third path is the `passively-stop-share` event, which fires when the local user is forced to stop:

```typescript
const handlePassiveStop = () => {
  setIsSharing(false);
};
client.on('passively-stop-share', handlePassiveStop);
```

Because the component chooses its button from `isSharing`, this reset brings back "Share Screen" after a forced stop.